Half a formula landed in a customer's budget sheet. The spreadsheet assistant responsible streams from Claude Opus 5.6, takes the SDK stream helper's final message, and executes every edit request it finds there.

Those requests are `tool_use` blocks, and a block's presence does not mean it is ready. A stream helper's final message can end with a `tool_use` block whose input is incomplete, for instance when strict tool use (`strict: true`) ends in `schema_enforcement_failed` on Claude Opus 5.6 or Claude Sonnet 5.6. Run tools only when `stop_reason` is `tool_use`, and on a stream only after the `message_stop` event.

```python
# after message_stop
if final_message.stop_reason == "tool_use":
    calls = [b for b in final_message.content if b.type == "tool_use"]
```

Work from that list in the Python code rather than an expected count, since a successful response can hold fewer calls than Claude made.